**`sessionRetentionHold` and its end date**

`sessionRetentionHold` is a Claude Desktop on 3P setting that stops working on December 17, 2026, so admins should not plan a legal hold around it. In Claude Desktop on 3P, the desktop app running on a third-party cloud provider, conversation history lives on each user's computer, which makes retention on devices an admin decision. The way to apply a legal hold is through the retention periods: set the chat, Cowork, and Code periods to 3650 days for every user who is on hold.